During code review at a travel agency, someone flags a line of Python that joins a folder path with an attachment's name and writes the download there. The job saves itineraries from claude.ai chats through the Compliance API for Claude Enterprise.

The name can come from the `filename` field in Get chat messages or Get file metadata, or from decoding `filename*` in the `Content-Disposition` header. Whichever route is used, the value is untrusted until it passes three checks: keep only the base name, allow only characters that are safe on the target filesystem, and refuse names beginning with `-` or `.`.

```python
import os, re

def output_name(filename):
    base = os.path.basename(filename.replace("\\", "/"))
    if base.startswith(("-", ".")) or not re.fullmatch(r"[A-Za-z0-9._ -]+", base):
        raise ValueError("unsafe file name")
    return base
```

The allowed character set here is one example, and it should match the filesystem in use.